**Stop, fix, repeat: handling a failed proxy check on a Compose tunnel**

A Docker Compose host whose Claude Enterprise MCP tunnel proxy failed its check after a change shouldn't take requests, so `docker compose stop tunnel-client` is the first move. Fix the error next, and afterwards repeat the recreate command in full:

```bash
docker compose stop tunnel-client && docker compose up -d --force-recreate mcp-proxy tunnel-client && sleep 5 && docker compose logs mcp-proxy
```

Success or failure is read from that output, where the proxy's log must show `mcp-proxy listening`.